Whether Claude may join a meeting attended by people from outside the organization is controlled by an organization setting, and changes to it show up in the Claude Compliance API. A caller of `GET /v1/compliance/activities` finds them inside a `ClaudeOrganizationSettingsUpdated` activity, as an entry in `updates`. The value before the change sits in `previous_value` and the value after it in `current_value`, both optional and both boolean or null. The entry to look for has the `type` `claude_meetings_external_guests_enabled`.